**What am I agreeing to with `always_allow` on an MCP server?**

*I reviewed all the tools on a third-party MCP server and they look harmless. Fine to set the toolset to `always_allow`?*

Your review covers today's tools, but the policy covers more than that. In Claude Managed Agents (beta), a policy set in `default_config.permission_policy` on an `mcp_toolset` entry applies to the MCP server's tools, including any the server adds later. With `always_allow`, those future tools would also run without a check.

Reserve `always_allow` for an MCP server that you trust. If a person must approve each call to this server, set `always_ask`, which makes every call wait for approval.